**`cache_control` limit when `thread` is set**

`cache_control` marks a prompt caching breakpoint, and a Claude Messages API request that sets `thread` (message threads, beta) can contain at most 4 of them. Going over the limit returns status 400 with the code `thread_unsupported_request`, and `error.details.unsupported` holds `cache_control`. With five breakpoints, the error message reads:

```text
thread: a maximum of 4 blocks with cache_control may be provided when `thread` is set. Found 5.
```